**How to protect legacy code with permission rules in the Code Modernization plugin**

By convention, the commands of the Code Modernization plugin for Claude Code never edit the legacy code. Its README recommends backing up that convention with permission rules.

1. Create `.claude/settings.json` in the workspace:

```json
{
  "permissions": {
    "allow": ["Read(**)", "Edit(analysis/**)", "Edit(modernized/**)"],
    "deny": ["Edit(/legacy/**)"]
  }
}
```

The allow rules cover the output folders and the deny rule covers the legacy code. The `preflight` command checks that the deny rule is present.

2. Do not add a `Write(path)` rule, because it is never consulted. File writes are matched through the `Edit` rule, so the deny rule also applies to the `Write` tool. The leading `/` in `/legacy/**` anchors the rule at the workspace root.

3. Check whether `legacy/<name>` is a symlink, which is what the `--source` option creates. The deny rule matches the link's path and not the path of its target. In that case, allow reading the target with `"additionalDirectories": ["/path/to/code"]` and deny the real path with `"Edit(//path/to/code/**)"`.

4. Keep Bash on a prompted permission mode for `uplift` step 5b and `reimagine` phase E, the two steps that fan out many writing agents at once. The deny rule reaches Claude's file tools and the shell commands Claude Code recognizes, but a script that opens files itself is outside it.

5. Expect prompts for shell commands even in accept-edits mode. These include `python3` scripts, `scc`, `rsync`, build and test commands, and anything outside the workspace. Allow rules can be added for the ones you trust.